A product engineer is building an agent that drafts weekly operations reports. She has a written list of what a good report contains, and she would rather not read every draft and send back the weak ones herself.

Rubrics in Claude Managed Agents, marked beta in Delba de Oliveira's July 22, 2026 article on verification loops, fit her need. Claude Managed Agents is a managed agentic service, and it allows users to verify outcomes against a rubric, meaning the criteria an outcome is graded on. The check is done by a separate grader agent. Failures loop back for rework automatically.

Her list of requirements becomes the rubric. The grader agent verifies each outcome against it, and a report that fails returns for rework without her sending it back. The article lists this among the built-in support Claude has for verification loops.